Consistency and clarity for AI consumption are the stated reasons to avoid second person when writing a Claude Code skill. Phrasings like "You should do X" and "If you need to do X" give way to objective instructions such as "To accomplish X, do Y". Instructions lead with the verb, a style known as imperative/infinitive form. The rule appears in the skill-development skill of the plugin-dev plugin, found in the GitHub repository anthropics/claude-plugins-official.